**Which control to adjust when Claude thinks too little or costs too much**

Suppose Claude rarely thinks on hard prompts even though thinking is on. The remedy in the Claude API is higher effort, followed by prompt wording that steers thinking. The opposite complaint, slow or expensive responses, calls for lower effort, which shrinks the whole response and its thinking together. Both fixes use `output_config.effort`, the setting for the amount of work in a response. Whether thinking blocks are used at all is set elsewhere, by the `thinking` field.